**Can I vet the shell commands that a Claude Code skill injects before they execute?**

Our team shares skills, and some of them contain injected shell commands. I'd like a checkpoint in front of those.

**Answer:** There is a hook event for exactly that moment: `PreSkillShellCommand`. Skills give Claude additional instructions and executable commands, and hooks are actions you define that Claude Code runs at set points in its lifecycle. `PreSkillShellCommand` fires before a skill's injected shell command runs, and a hook attached to it can block that command. To use it, add `PreSkillShellCommand` as a key inside the `hooks` object of your settings file, alongside any event keys already there.